Kwame, an architect at a logistics firm, has a Model Context Protocol (MCP) client that signs in against several authorization servers. He wants to stop an attacker from making the client confuse one server's reply with another's, and he asks which defenses exist.

MCP proposal SEP-2468 (created 2026-03-25) notes that OAuth specifications offer two mitigations for such mix-up attacks. One is requiring the issuer (`iss`) parameter, which identifies the authorization server in its response. The other is using a unique `redirect_uri` for each issuer that the client interacts with.

For MCP environments the proposal recommends the first. A per-issuer `redirect_uri` is not possible with Client ID Metadata Documents and is operationally expensive with Dynamic Client Registration. Kwame should therefore have his client compare `iss` with the expected issuer, confirming details in the current MCP specification, since the Final proposal is a historical record.